**Per-pane records and markers left by older add-in versions**

A device may once have held a local storage marker for every closed pane and a `claude-office-inflight` record for every open one. A record noted things such as a random ID, the Office app, and what the pane was doing, but no document, conversation, or account details appeared in either item. Present versions no longer write them and remove leftovers whenever an add-in sharing that store opens. They were the crash-detection data of Claude for M365 versions from December 3 to 7, 2026.